Marek administers a fleet of Linux workstations and wanted one line that hides every certificate key on the disk from commands Claude Code runs. He wrote `/**/*.pem`, then found that the files were still readable.

In Claude Code's `sandbox.filesystem.denyRead` list, which blocks sandboxed commands from reading paths, `/**/*.pem` covers nothing on Linux and WSL2 and so blocks no reads at all. On those platforms a wildcard other than a trailing `/**` works only after the first directory name, and Marek's begins before any directory name. The working form names a top-level directory first:

```json
{
  "sandbox": {
    "filesystem": {
      "denyRead": ["/srv/**/*.pem"]
    }
  }
}
```

That entry reaches only `/srv`. Marek needs a separate entry of the same shape for each top-level directory that holds `.pem` files.